Keeping AI agents limited to the data they are authorized to see is a result that Dremio claims for its agent offering. By Dremio's description, an agent works with data in the same way a Dremio user does, so row- and column-level security, fine-grained access controls and shared business definitions are all respected. The offering is Dremio's Model Context Protocol (MCP) server, presented in the Claude marketplace under the name Dremio Cloud.